The Splice MCP Server is expected to grow, according to Splice's listing on the Claude marketplace. The listing states that more tools will be added over time and that they will bring more of Splice's capabilities to users' workflows. It currently names five tools: `describe_a_sound`, `create_stack`, `prompt_to_stack`, `share_stack` and `download_asset`.